**Write access for contributors from across the organization**

Many people who submit `intent.md` proto-specs under Anthropic's AI-native SDLC playbook come from different parts of the organization, so someone has to decide who may write to the place where those files are kept. That decision falls to a technical team member, who also creates the location. The work is a one-time task, and it belongs to the platform or engineering team. The shared, version-controlled location they create is called the intent home.